**Q: Total beginner question: is the Claude API text only, or can I send it a picture?**

You can send pictures. The Claude Platform feature is called vision, and it lets Claude read and analyze images that you send to it. If your app has an image and a question about it, vision is the feature to use.

For PDF files there is a separate feature, PDF support, through which Claude reads the text, pictures, charts and tables in a PDF. Use vision for images and PDF support for PDF documents.